A 5xx status doesn't always lead the Anthropic Ruby SDK to retry a Claude API request, even though such errors are retried by default. A response header can override the status in either direction, with `false` meaning no retry and `true` meaning retry. That header is `x-should-retry`. When another attempt follows, the pause lasts as long as the `retry-after` header says, or a short exponential backoff is used.